Every matter in Anthropic's privacy-legal plugin (claude-for-legal repository) carries a dated record of what has happened on it, in which entries are only ever added and the newest sits first. The record begins with one entry headed with the date and "Matter opened". That entry states that intake is completed, gives the slug and an active status, and keeps any early context that goes beyond `matter.md`, for example "Opened in response to inbound MSA draft from [counterparty]." The matter-workspace skill stores this log as `history.md` in the matter's folder.